**We restrict SSH hosts for Claude Desktop with an allowlist. Can a deep link to an unapproved host get around it?**

It can't. `sshHostAllowlist` is the Claude Code managed settings key that limits Claude Desktop's SSH sessions to approved hosts, and Desktop checks that key when it connects. A `claude://code/new` link with an `ssh_host` parameter opens the page for starting a new session, and the connection is still subject to the allowlist check.

The same rule affects links you write for your own team: naming a host in a link gives it no exemption from the allowlist you deployed. SSH links require Claude Desktop v2.110.0 or later, and Desktop asks the user to confirm before it selects the connection.